**`mcp__<server>__*` entries in a Claude Code subagent's `tools` list**

An entry made of `mcp__`, a server's whole name and `__*` gives a Claude Code subagent that MCP server's tools. Spell the name the way the server's tool names spell it. In `mcp__reports__v2__get_totals` the server name is `reports__v2`, so the entry is:

```text
mcp__reports__v2__*
```

The shorter `mcp__reports` names a server called `reports`, and with it the subagent gets none of the `reports__v2` tools.